A solo copyright attorney has no general counsel or department head above him, and he wonders what a table of sign-offs could mean in an office of one. The cold-start-interview skill of Anthropic's ip-legal plugin, in the claude-for-legal repository, branches on this. The approval matrix is the part of the practice profile that covers sign-off, and Claude is told to write it according to the practice setting given in Part 0 of the interview.

For a solo or small firm, the matrix is consult-based. For in-house, midsize or large practices, it is the approver chain. The instruction ends with "Do not mix," so a profile holds one form only. His profile gets the consult-based version, while a lawyer in a corporate legal department would get the approver chain.